`mcp-client-2026-09-15` is the MCP connector's header on the Claude API. Sent in addition to the `inline-tools-2026-09-15` header, it allows the tool definition carried by a `tool_addition` block in a mid-conversation system message to be an MCP toolset. Carrying tool definitions in system messages partway through a conversation is a beta feature, which Anthropic announced on September 22, 2026.